An Anthropic client SDK's major version determines which Claude API version it sends by default: each major version sends one API version. Moving to a new API version, for example `2026-10-21`, is done by upgrading to a new major version of the SDK. This applies to the client SDKs for Python, TypeScript, C#, Go, Java, PHP, Ruby, and Rust (in beta).